An engineer on a game-studio build bot wants alerts sorted by cause whenever Claude's lookup of build commands fails. She has a timeout alert keyed to `execution_time_exceeded`, and it has never fired.

The bot relies on the Claude API's tool search tool, which discovers deferred tools on demand. Execution failures arrive in a 200 response as `tool_search_tool_result_error` content with an `error_code`. The API defines four values:

- `invalid_tool_input`: the search input was invalid, such as a malformed regex or a pattern over the 200-character limit.
- `unavailable`: the search couldn't run, for example because it timed out or the service was unavailable.
- `too_many_requests`: the rate limit for tool search operations was exceeded.
- `execution_time_exceeded`: defined, but not returned by tool search.

Because tool search reports a timeout as `unavailable`, her alert should watch that code, keeping in mind that it also covers service unavailability.